The `traceparent` value arriving at your MCP server from the Claude API points to a particular span in API tracing. Whether the message is `tools/call`, `tools/list`, `initialize`, or another request or notification, it has a span of its own, called an MCP client span. This coverage began on December 15, 2026 and applies to Managed Agents sessions and the Messages API.